**Uploaded a build, but members still see the old one**

*New to the Claude Enterprise Plugins API. My upload succeeded and `latest_version_id` changed, yet nobody got the new build. The plugin shows `served_version_pinned: true`. Did something break?*

Nothing broke. Your organization-owned plugin is pinned, so new versions do not go out on their own. A version that arrives through the Plugins API, or through a Git synchronization, gets stored and moves `latest_version_id` (the newest version). It leaves `served_version_id` (the version members receive) alone until someone chooses the new version.

Release pipelines rely on this gap: upload every build, test it, and promote it only when it is ready. To promote, set the served version with `POST /v1/organizations/plugins/{plugin_id}`.